GDPval scores in Anthropic's cost-optimization guide for Claude Platform may differ in absolute terms from published GDPval results, because a Claude model served as the grader. GDPval evaluates knowledge-work deliverables against task rubrics. Anthropic ran it on August 2, 2026, over 210 tasks of the released gold set and gave each task a single attempt.